**Longer responses at half the price**

Two benefits come from moving a long-generation job out of synchronous calls: input and output tokens cost 50% less, and responses can reach 300K tokens. Both come from the Message Batches API with Claude Haiku 5.5, although the larger output limit is in beta and requires the `output-300k-2026-03-24` header. A synchronous Messages API request to the same model tops out at 128K output tokens.